**Before I add the Velocity for Shopify plugin to Claude, I'd like to know what actually comes with it and where it connects. What's in the package?**

The Claude marketplace page for Velocity for Shopify shows one item under "What's included": a connector named Velocity, which connects to api.velocity.shop. The listing describes Velocity as a Shopify app for B2B brands that sell through sales reps, and says the app calculates commission on every order. The plugin that contains this connector is used to manage sales reps, teams, customer ownership and commissions in Velocity for a Shopify store.